An exploration or brainstorming phase opens almost every coding session for the author of "A field guide to Claude Fable 5," a Claude Code article from July 6, 2026. The phase helps the author begin with intent and define the project's scope, so that it ends up neither too narrow nor too wide. In this guide to Claude Fable 5, the author notes that Claude often finds high-value approaches they would have missed, and also that it sometimes misses the forest for the trees.